**Ten users start sessions against the same Claude Managed Agents agent. Are they all sharing one workspace?**

No. Managed Agents (currently in beta) provisions a container per session, so ten sessions mean ten containers, each serving as that session's workspace. The container is where the agent's tools execute: bash commands, file operations and code.

The agent loop is a separate piece and doesn't live in any of those containers. It runs on Anthropic's orchestration layer. What the ten sessions have in common is the Agent they reference, which is a persisted configuration of model, system prompt, tools, MCP servers and skills. The workspace belongs to the session, while the configuration belongs to the agent.